**The `setup` service as the dividing line between MCP tunnel install paths**

`setup` is the Docker Compose service that exists only in the programmatic-access install of MCP tunnels on Claude Platform (research preview). It authenticates through Workload Identity Federation and leaves the tunnel domain, the tunnel token and the certificates in `data/`. The other path has no `setup` service, so you fetch the token, generate the certificates and register the CA by hand. That manual path fits tunnels where **Set up programmatic access** wasn't turned on, and it also suits local development and testing.

```bash
docker compose run --rm setup
```